An open-source maintainer named Ingrid wants to post her benchmark page for anyone on the internet, but it carries weeks of back-and-forth notes from her team. She wonders whether strangers will see those notes, or whether going public wipes them. The page is a Claude Code artifact, a live web page that Claude Code publishes to claude.ai, and neither thing happens.

When an artifact is shared publicly, people whose only access is the public link don't see its comments and can't add any. The existing comment threads stay on the artifact, and Ingrid and the artifact's editors can still read and reply to them. A public link needs no claude.ai sign-in to open. On Team and Enterprise plans, an Owner controls public sharing.